**Q: The SDK helper hides the `previous_message_id` plumbing for Claude message threads. Can I still see which response it will continue from?**

You can. In a message thread (beta header `message-threads-2026-08-12`), each continue request names the `id` of the previous response in place of resending the conversation. The helper exposes the response `id` that its next turn continues from:

| SDK | Accessor |
| --- | --- |
| Python, Ruby | `thread.previous_message_id` |
| TypeScript | `thread.previousMessageId` |
| C# | `thread.PreviousMessageID` |
| Go | `thread.PreviousMessageID()` |
| Java | `thread.previousMessageId()` |
| PHP | `$thread->previousMessageId()` |

Watch the capitalization: C# and Go end the name in `ID`, while TypeScript, Java, and PHP use `Id`.